**Which delivered Claude Code settings wait for the user's approval**

An administrator who pushes hooks, proxy or base-URL environment variables, or anything that runs a shell command through server-managed settings should expect a prompt in those Claude Code sessions that ask for approval, and a rejection there closes Claude Code. Any hook definition counts. Among delivered `env` variables only certain ones count, proxy and base-URL variables being examples. The group that executes commands is known as shell command settings, and it includes `otelHeadersHelper`, `statusLine` and `apiKeyHelper`. This list is not exhaustive, since several sandbox settings need approval too.